# Troubleshooting AI-assisted course development with "AI Fluency for educators"

Each entry matches a difficulty an educator might meet to what the Claude Academy course "AI Fluency for educators" teaches or recommends. The course applies the 4Ds of the AI Fluency Framework, which are Delegation, Description, Discernment, and Diligence.

**You explain your teaching situation from scratch for every AI task.**
Write it down once. The course shows how to build a teaching context document, a reusable record of your pedagogical values, your constraints, and the profile of your students.

**An AI-generated study guide reads well but does not suit your class.**
Use the Description-Discernment loop, named for two of the 4Ds. The course teaches it as the way to evaluate AI-generated materials and refine them, and the standard you measure against is your students' needs.

**You are unsure what you are responsible for before AI-assisted materials reach students.**
This falls under Diligence. In the course, practicing Diligence in AI-assisted course development has three parts:

- verifying accuracy,
- documenting the role that AI played,
- maintaining academic integrity.

**The 4D concepts feel thinly explained.**
That is expected, because "AI Fluency for educators" touches on foundational AI Fluency concepts only lightly. The course to take for deeper understanding is the earlier "AI Fluency: Framework & Foundations", and participants who want that depth should finish it before beginning the educator curriculum.